**Where a plugin can carry LSPs, commands, hooks, and agents**

LSPs, commands, hooks, and agents are four things a developer can put in a plugin on top of MCP servers and skills. Anthropic mentioned them on September 25, 2026 while describing plugin bundles, the GitHub-hosted packages submitted to the Claude directory. The product it named as the place where plugins can include these four is Claude Code.